Files in Google Drive that need organizing can be handled with Claude in Chrome. For a practical example, Claude Academy offers a 15-minute entry with the Personal tag on its use cases page, academy.claude.com/use-cases. A reader browsing the Claude in Chrome entries there will see it named "Organize files in Google Drive".